**Q: I've heard that Claude for Manufacturing syncs its Quality Register with our M365 quality library, so the two end up matching. Is that how it works?**

No, the plugin writes nothing to the library. What Claude for Manufacturing allows is a read-only check, and only where the M365 quality library is readable in that run. The check may look for NCRs (nonconformance write-ups) that exist in the library but are missing from the Quality Register, the plugin's own dashboard of NCRs that were run through it. Any it finds appear in a separate list headed "In the library, not in this register". That list shows you the gap between the two, while the library stays exactly as it was.